Developers who reach Claude through Microsoft Foundry, Claude Platform on AWS or Amazon Bedrock, including bedrock-runtime, can reuse cached prompt prefixes to cut cost and latency. The same holds for Claude Models on Google Cloud, in both Google managed and Anthropic managed forms, and for the Claude API itself. On every one of these platforms the feature, prompt caching, is stable.